**My client checks for refusals only on the final idle. Good enough with async tools?**

It isn't. In a Claude Managed Agents session with async tools, check whether `stop_details.type` is `refusal` on every idle, including one with `requires_action`, and read `session.error` events too. In Python:

```python
if event.type == "session.status_idle" and event.stop_details:
    print(f"Stopped early: {event.stop_details.type}")
```

Refusals and errors can stop the agent while leaving its scripts open. Runtime accrues while those scripts work, and can also accrue while the server has paused them because the agent has a lot of unread output. A `user.interrupt` ends them. Only an idle reports a refusal, and one might never come, so a quiet `running` session can need a `user.message` or a `user.interrupt`.